**Lovable MCP Server: database tools**

The Lovable MCP Server is the connector that the Claude marketplace lists as Lovable, and it lets users create, iterate on, inspect, and deploy Lovable projects. Its database tools are these two:

- `get_database_status`
- `enable_database`

They close the connector's marketplace tool list, with `get_database_status` second to last and `enable_database` as the final entry.